A technical writer is assembling an onboarding wiki for a team that builds integrations on the Model Context Protocol (MCP). She finds a proposal saying that servers may only ask clients for things while handling a client's call, and she wonders whether she can paste it in as today's rulebook.

The document is SEP-2260, titled "Require Server requests to be associated with a Client request." It is a Standards Track proposal with Final status, created on 2026-02-16 by the MCP Transports Working Group and sponsored by Caitie McCaffrey (@CaitieM20), with pull request #2260. It is kept as a historical record of the design as accepted, so protocol changes made after finalization don't appear in it. She can cite SEP-2260 for background and reasoning, but her wiki should send readers to the current MCP specification and its changelog for authoritative requirements.